`references/` is the directory of per-topic reference files in the `build-zoom-rest-api-app` skill, which belongs to the partner-built Zoom plugin in the anthropics/knowledge-work-plugins repository. The skill describes the directory as "39 files covering all Zoom API domains" and sorts them into five groups: Core APIs, Communication, Infrastructure, Advanced and Additional API Domains. Examples of its files are `references/meetings.md` and `references/phone.md`.